To estimate what a pricier Claude tier would cost at low effort, the developer of a data-cleaning agent multiplied its token prices by the token counts of her current best configuration, which runs at higher effort. The estimate looked too high to bother testing.

Her token profile was the wrong one. In an eval-driven cost search, a cell (one model tier at one effort) is projected from billing texture: the tier's token prices times a measured token profile matched to the candidate's effort. A low-effort candidate projects from a low-effort cell's recorded profile.

The profile of the incumbent, the current passing cell, overstates the candidate by roughly the effort ratio when it comes from a higher effort. One measured case read 2.8× too high, and the effort-matched projection reversed the verdict to cheaper than the incumbent. She should recompute from a low-effort run.